`claude_code_mcp_events_enabled` and `claude_code_desktop_mobile_simulators_enabled` are Claude Code settings update types in the Claude Compliance API feed at `GET /v1/compliance/activities`, found in the `updates` array of a `ClaudeOrganizationSettingsUpdated` activity. The first records a change to the organization setting that lets members have Claude Code watch MCP servers for events and act on them. The second records a change to the setting that lets members, and Claude on their behalf, use mobile simulators in Claude Code Desktop.